Signature, fingerprint, tool call: an MCP tunnel install in Claude Enterprise clears these three checks in sequence while it adopts a certificate authority (CA) that setup added. First, `openssl verify` has to print `OK`. Next, an Owner confirms that the printed CA fingerprint is that of the added CA. Last, a tool call has to work through the tunnel. Only then is the old CA revoked. The order matters because any install still using a revoked CA starts failing requests immediately.